On a freshly set up laptop, Keiko asks Claude Code to run her test suite. The shell command is refused, and the message tells her that the sandbox is off for the session. She had turned sandboxing on and wonders whether something denied this particular command.

The refusal is how Claude Code reports a sandbox that couldn't start. Version 2.1.328 (November 19, 2026) changed this reporting: the next sandboxed Bash command is refused and says that the sandbox is off for the session. The message is about the sandbox's state for the whole session, so Keiko should treat the session as having no sandbox.

There is one exception. The changed reporting applies unless `sandbox.failIfUnavailable` is set. Keiko's settings don't include that option, which is why the news reached her through a refused Bash command.